Staff at a furniture manufacturer sign in to their work tools through the company's identity provider in a browser. When they launch Claude Desktop, though, they get a device-code sign-in, and the helpdesk manager wants the familiar company login.

The app gets its settings from a bootstrap server, an HTTPS endpoint the company hosts that returns per-user configuration. The `bootstrapOidc` key, an object available since Claude Desktop 1.10628.0, describes the organization's OpenID Connect identity provider. With it set, the user's token from a browser sign-in is sent as Bearer to the bootstrap server. When `bootstrapOidc` is unset, the bootstrap sign-in uses a device code on the bootstrap server's own origin.

The manager adds the key in the local configuration file or an MDM profile, where it must be written as one JSON string.